Before pointing an automated reviewer at real code, a QA lead wants to watch it work on something disposable, and to know roughly how long that takes and what it costs.

The pull request review crew in anthropics/claude-quickstarts ships a demo for this. It uses a small shop, `tinyshop/`, and a pull request that adds a button to quote postage. The change contains a bug that none of its own tests catch. After setup, she runs:

```bash
python demo.py
```

The script builds a copy of the shop with the pull request, runs the crew of Claude agents on it and prints the comment that the crew would post. In the authors' test setup, the demo took about 14 minutes and cost $0.68, plus $0.40 for Claude Code's own classifier, which checks commands in auto mode.